**`aqua-feature`: AQUA stage 6**

`aqua-feature` builds a feature or a change in an AQUA project, meaning a project in the staged workflow of the Aqua plugin for Claude. It is stage 6. Its first step is to size the work, and the size determines the path. A small change takes a lean path under Ponytail, one of the foundations of Aqua's feature loop along with GitHub Spec Kit and security skills. A large feature gets a path that includes research and at least 3 questions.